The `/source` slash command belongs to the private-equity vertical plugin in Anthropic's GitHub repository anthropics/financial-services, and it exists for sourcing deals. A vertical plugin in that repository bundles skills, slash commands and data connectors for one area of financial services. The command is defined in the file plugins/vertical-plugins/private-equity/commands/source.md, whose front matter gives its description:

```yaml
description: Source deals — discover companies and draft founder outreach
```

That line names its two jobs: finding companies and preparing messages to their founders.